Missing guard, parse before check, and out-of-order or repeated acceptance are the three shapes used to sort cases where an implementation handles a message at a point its protocol ordering does not permit. For each finding, the smallest fix is named, for instance checking state before parsing. Designing or applying a gate or patch is out of scope. These are checklist rules of the Early Reachability Audit, stage 2 of attack-surface-analysis in the Claude Security plugin.